**Q: Claude Code is sending a model name that my Microsoft Foundry resource has no deployment for. I have to create a new deployment to fix that, right?**

Creating the missing deployment is one fix, but it isn't the only one. You can instead set or pin your model to the name of a deployment that already exists in the resource. Pinning means assigning a deployment name to the matching model variable. If your Sonnet deployment is named `claude-sonnet-5`, for example:

```bash
export ANTHROPIC_DEFAULT_SONNET_MODEL='claude-sonnet-5'
```

Either approach addresses the mismatch that can cause `DeploymentNotFound`, `There's an issue with the selected model`, and `The model <model> is not available on your foundry deployment` in the Claude Code CLI. If you create a deployment, select a specific model version rather than "auto-update to latest."